**Omitted response and new async results (Claude API)**

An omitted response is a Claude response left out of `messages`, for example because it is empty or because `max_tokens` cut it off in the middle of a tool call. The last `user` message then remains the end of `messages`, so a new result for an async tool call goes there. A message holds only one result per call. If it has nothing for this call, add the new running or final result. Leave the other blocks unchanged, including the answer to a `wait` call, which says how that wait ended.